**Viewing linked accounts in Subtotal: For Shoppers**

Subtotal: For Shoppers, a plugin in the Claude marketplace, lets a user see the retail accounts they have linked through Subtotal. For each of those accounts, the user can also see which brands receive purchases from it. A user with a Walmart account and a Target account linked, for example, can view both accounts along with the brands receiving purchases from each one.